**How does Anthropic's on-call Claude decide whether an alert is worth waking someone up?**

It checks written criteria. In the Claude Tag setup used by Anthropic's Continuous Integration team, Claude monitors every relevant alert in each alert channel and goes through the criteria in a root markdown file named `oncall.md`. From those it determines whether the alert can wait until morning or the on-call engineer needs a page. Sachin Malhotra's August 18, 2026 article gives an example of what a rule could be once tuned from the data: "If the error rate is greater than 2% for longer than 5 minutes AND it's not a known deploy window, page the on-call otherwise write it to lessons.md." The file `lessons.md` is the team's running markdown log of resolved incidents.